`OLD` names the running Compose project and `NEW` names its replacement during a no-gap change to a Claude Enterprise MCP tunnel, the Docker Compose procedure that keeps a single host serving. One line in step 2 sets both:

```bash
OLD=$(docker compose config | sed -n 's/^name: //p'); NEW=mcp-tunnel-$(date +%s)
```

The first assignment reads the current project's name out of the Compose config. The second builds a name for the second project. Later commands pass these values to `-p`, all in the same shell, and the last step ends with `unset OLD NEW`, which clears them.